**Finding tool calls that were blocked or held in a Managed Agents session**

Where can I see which tool calls the server denied or paused? I'm on Go, and a colleague uses Java.

**Answer:** In Claude Managed Agents (beta), read the `evaluated_permission` field on the session's tool-use events. It appears on three event types:

- `agent.tool_use`
- `agent.mcp_tool_use`
- `agent.custom_tool_use`

The field's spelling depends on the SDK language. In Go and C# it is `EvaluatedPermission`. In Java and PHP it is `evaluatedPermission`. So you would read `EvaluatedPermission`, and your colleague would read `evaluatedPermission`.

One extra step applies to multiagent sessions: list the events of each thread as well, and check the field on those too.